A smart-home hub lets Claude adjust thermostats. The handler crashes whenever arguments arrive with a required field missing, so the developer is sketching a repair layer that patches malformed arguments before they reach the device.

Strict tool use on the Claude API addresses this. Adding `"strict": true` to a tool definition makes each completed tool call match the tool's `input_schema`, the JSON Schema that defines its parameters.

```json
{
  "name": "set_thermostat",
  "description": "Sets the target temperature for one room. Use it when the user asks for a temperature change.",
  "strict": true,
  "input_schema": {
    "type": "object",
    "properties": {
      "room": { "type": "string" },
      "degrees": { "type": "string" }
    },
    "required": ["room", "degrees"],
    "additionalProperties": false
  }
}
```

The setting concerns the shape of completed calls. Whether a call happens is governed by the `tool_choice` parameter. On Claude Opus 5.6, which doesn't accept forced calls, the hub leaves that at `auto` and still checks the response for a `tool_use` block.